**Q: If the TRES third-party contacts export comes back with zero addresses, that probably just means we've already named everyone, doesn't it?**

That is the likely explanation. The `tres-export-3rd-party-contacts` skill, in the TRES Finance plugin for Claude Code, looks only for unidentified addresses, meaning external counterparties that haven't been named yet. An empty result set therefore most likely means that all counterparty addresses are already in the TRES contacts list. The skill treats this as an edge case and instructs Claude to tell the user that no unidentified addresses were found. It describes this cause as likely rather than certain.